The changelog entry "Fast mode in Claude Code is now supported on Google Cloud," which Anthropic dated November 10, 2026, listed its account type as API. Its other labels gave the feature as Fast mode and the department as Engineering. The announcement concerned fast mode with Claude Fable 5.2 in the Global, US, and EU regions.